**Q: I'm new to this. If I ask Claude for recent immunology preprints, how does it narrow things down, and how do I learn which subject areas I can filter on?**

With the bioRxiv connector enabled, Claude uses the `search_preprints` tool. It finds preprints (manuscripts shared without peer review) by date range, by subject category such as neuroscience, genomics or immunology, or by recent submissions. Each result comes back with its DOI, title, authors, abstract and category. To see your filtering options, ask Claude to list the categories. The `get_categories` tool returns all 27 bioRxiv subject categories, which span disciplines from animal behavior to systems biology.